**Q: What does `truncated: true` mean on a Claude Compliance API local session?**

It means that the session has more inference calls than the service can return for one session, a limit of 100,000. The field is a boolean that defaults to false, and it stays false for every session within that bound.

When `truncated` is true, two things change. The messages endpoint returns only the session's earliest calls, up to 100,000, and ends before the session does, so the most recent activity is missing from it. The `updated_at` timestamp also becomes a lower bound on the latest call, and it can differ between the list endpoint and the retrieve endpoint, `GET /v1/compliance/apps/sessions/local/{local_session_id}`.